Fragmented answers made of short bullets can be countered with explicit, detailed guidance in the prompt to a current Claude model. Spell out each rule: long-form writing goes in flowing paragraphs; bold and italics are avoided; Markdown is kept mainly for inline code, code blocks and simple `##` or `###` headings; ordered and unordered lists appear only for truly discrete items or at the user's request. These rules can sit inside `<avoid_excessive_markdown_and_bullet_points>` tags. Be careful with strictness, since on some models, such as Claude Fable 5.1, it can remove structure that the content actually needs.